`src/claude-code` and `test` are the two directories that the README of the GitHub repository anthropics/devcontainer-features lists as its contents. The first, `src/claude-code`, holds the Claude Code CLI feature, a Dev Container Feature that installs the Claude Code CLI. The second, `test`, holds the automated tests for that feature.